**Q: When I enable a plugin through the `/plugin` panel in Claude Code, it takes effect right away. But I installed one from a second terminal window and my open session ignores it. Why the difference?**

The panel triggers a reload for you, and the shell command doesn't. When you close the `/plugin` panel with pending changes that you made in it, Claude Code runs `/reload-plugins` automatically. That command applies plugin changes to the running session without a restart.

A change that happens outside the panel, such as a `claude plugin` command run in another terminal, stays pending until you apply it. Go back to the open session and type:

```text
/reload-plugins
```

Claude Code then reloads every active plugin and prints a one-line summary of what loaded.